**How to review and steer Claude's work in VS Code with Claude Code 2.1.275**

These steps rely on what Claude Code 2.1.275 delivered on September 17, 2026.

1. **Choose where sessions open.** Set Preferred Location to Sidebar. The release changed New session in a Claude editor tab to open in the sidebar under that setting, where previously it always created another tab.

2. **Send an image by itself.** The VS Code extension gained support for sending an attached image with no typed text. The release also began saving pasted and attached images where Claude can open them as files without a permission prompt, in VS Code and Desktop among other places.

3. **Review an edit piece by piece.** In the proposed-change diff tab, the release placed accept and reject buttons under each change, so one part of an edit can be accepted and another rejected.

4. **Write follow-ups while Claude is busy.** In the extension, a message sent mid-task was changed to wait at the bottom of the conversation until Claude starts on it.

5. **Tidy memories and servers.** The Memory dialog gained viewing, editing and deleting of a saved memory. The MCP servers dialog gained a Retry link for when the server list fails to load.

Two changes in the same release were not specific to the extension. A send-now key, ctrl+enter or ctrl+x ctrl+s, was added to interrupt the current turn and send every queued message at once, with sent and queued messages shown in gray until the model receives them. Hosted sessions also started keeping an unanswered permission prompt up after a container restart instead of asking a second time.